**A bill that rises only when files reach the model**

An application uploads a batch of contracts to the Claude API, lists them nightly, reads their metadata and deletes stale ones. None of those calls is billed, and neither is downloading a chart that the code execution tool generated. Charges appear once a contract's content is included in a Messages request through its `file_id`, because that content counts as input tokens. This is the pricing rule of the Files API: managing files costs nothing, while using them in Messages is charged like other input.